Solvely.ai, an education company that builds on the Claude Platform, saw two productivity gains that Anthropic's case study lists among its key results. Pair-coding productivity increased by 5x through AI-assisted collaboration. Research, product design, and creative brainstorming processes were accelerated by up to 8x, a figure stated as an upper bound and not as a typical result.